Zero broken conversations: that was the first result from a week of logs for a legal-drafting assistant on Claude Opus 5.5, and the engineer doubts it. The counter might simply be blind.

The doubt is reasonable. On models with preserved thinking, each `thinking` block's `signature` records the system prompt, tools and earlier messages, and the Claude API requires a match when the block comes back. An edit to that history is a prefix break. A count of zero means something only after the API has been seen reporting a known edit.

The self-test of the Python migration probe, `drop_block_probe.py`, supplies that proof. It runs one deliberately broken conversation, using the `thinking-binding-controls-2026-08-01` beta, and confirms that the API reports the edit. The engineer runs it with a test key, never against production traffic, before recording a baseline. Without that step, later numbers can be meaningless.